**Q: I have a handful of scheduled tasks in Claude Desktop on 3P and I'm tired of clicking into every run each morning. Is there a quick way to see how they went?**

Look at the sidebar. In Claude Desktop on third-party (3P), each scheduled task in the Claude tab that is turned on has its own row there. The row is marked when the task's latest run:

* failed
* is waiting for you
* is unread
* is running

The marks tell you how the latest run went without opening it, so you can go straight to the one that failed or needs an answer. The rows cover tasks in the Claude tab that are turned on. For tasks in the Code tab, check the Code tab's **Scheduled** page, which shows the status of the latest run.